Twelve 3D printers in a makerspace are scheduled by a Rust program, and its author wants to see whether Claude can write readable instructions for each print job. She prefers a throwaway project for the trial and wonders which dependencies it takes.

The Rust quickstart for the Claude API adds two crates. `anthropic` is the Anthropic Rust SDK. `tokio` is the async runtime, added with the `macros` and `rt-multi-thread` features:

```bash
cargo new claude-quickstart && cd claude-quickstart
cargo add anthropic
cargo add tokio --features macros,rt-multi-thread
```

She then replaces the contents of `src/main.rs` with her program, whose entry point is an async `main` marked `#[tokio::main]`, and starts it:

```bash
cargo run
```

For credentials she can sign in with `ant auth login` or export `ANTHROPIC_API_KEY`. The SDK uses the CLI sign-in unless that variable is set.